**Design note: fallback credit in a service that uses server tools**

This service calls `claude-sonnet-5-5` with server tools and retries refusals on a fallback model. It uses fallback credit, in beta under the header `fallback-credit-2026-07-01`: a refusal may return a token, and redeeming it on the retry credits what the first model read from its cache.

**Continuing after tools ran.** When server tools ran before the refusal, the token is redeemable only by continuing the partial response. The retry appends the refusal's assistant content. Otherwise the API returns `fallback_credit_token: this token must be redeemed by continuing the partial response (append the assistant content from the refusal)`.

**Endpoints that constrain output.** Some endpoints set `output_config.format` or force a tool with a `tool_choice` of `any` or `tool`. Those requests can't use the appended-assistant form and must resend the original body without the extra message. If server tools also ran, neither form is accepted. The service then discards the token and reports the error or the cost to its caller, because a tokenless retry executes and bills those tools again.

**Preserving the request.** The retry uses the same betas as the refused request and keeps thinking blocks intact. A beta sent on only one side can produce the same mismatch message as a changed body.

**Measuring the result.** A successful retry doesn't prove that credit applied, so the service logs `usage.fallback_credit.status`. For `not_applied` it records `reason`, the failed check, since a corrected retry within 5 minutes can often still redeem. For `redeemed` it expects credit only on the portion that the first model read from cache.